The SAP HANA CLI plugin for Claude Code is a wrapper around hana-cli, an open-source project. According to the plugin's listing in the Claude marketplace, wrapping hana-cli gives the AI assistant full access to SAP HANA database administration and development commands "without leaving the conversation." The connection to Claude Code runs through the Model Context Protocol (MCP).